**Q: In a multi-turn chat, can the Claude SDK remember that a model already declined and stop asking it?**

Yes, if you give it somewhere to remember. With client-side fallback (beta), create one state object for each conversation and pass it with every request in that conversation. It records the model that took over, so later turns skip the one that declined. The Python SDK calls it `BetaFallbackState`, and you apply it with a `with` block:

```python
from anthropic import Anthropic, BetaFallbackState, BetaRefusalFallbackMiddleware

client = Anthropic(
    middleware=[BetaRefusalFallbackMiddleware([{"model": "claude-opus-4-8"}])],
)
state = BetaFallbackState()  # one per conversation

with state:
    response = client.beta.messages.create(
        model="claude-opus-5-5",
        max_tokens=1024,
        messages=[{"role": "user", "content": "How do I prevent buffer overflows in C?"}],
    )
```

Reuse the same `state` on each later turn of that conversation.